**Q: I want to keep Claude Code's sandbox turned on, but I need Claude's output on my clipboard. What works?**

Use the `/copy` command in two steps. First, ask Claude to print the content in its response instead of piping it to a clipboard tool. Second, run `/copy` at the prompt.

This works because `/copy` writes to the clipboard from the Claude Code process itself, not from a sandboxed command, so sandboxing doesn't get in its way. Utilities like `pbcopy`, `xclip`, and `wl-copy` are different: when Claude runs them inside a sandboxed Bash command, they can fail to reach the system clipboard and leave it unchanged.